Say an agent in Claude Managed Agents (beta) requests a custom tool that looks up stock levels. The SDK delivers the `agent.custom_tool_use` event but performs no lookup. Your own code does that and produces a text result, provided the call's `evaluated_permission` is `"allow"`. That code usually lives in one function, called as `call_tool(event.name, event.input)` in Python. The TypeScript form is awaited:

```typescript
if (event.evaluated_permission !== "allow") break;
// you write callTool(): run the tool and return its result as text
const result = await callTool(event.name, event.input);
```